**Q: Is `unwrap` allowed in hand-written anthropic-sdk-rust code? And how is outside JSON meant to be parsed?**

It depends on where the value came from. Among its rules for hand-written Rust code, REVIEW.md in Anthropic's anthropic-sdk-rust repository flags as Important any `unwrap`, `expect`, indexing or `panic!` on what the API, the network, a file or the environment gives.

For parsing, the rule points to `crate::wire`. JSON from outside the program that is read with `serde_json::from_*` into a `Value` or into a caller's type is reported as Important where `crate::wire` has the reader for it.